Support tickets keep arriving at a small software shop because people skip setup questions or type unreasonable numbers. The developer wants sensible starting values, mandatory answers and limits.

The product ships as an MCPB bundle, a local MCP server packaged with its runtime, and the v0.4 manifest's `user_config` fields (install-time settings) accept optional properties for this. `default` pre-fills a value and supports `${HOME}`, the user's home directory, as in `"${HOME}/Documents"`. With `required` set to `true`, install blocks until the field is filled. With `multiple` set to `true`, the user can enter multiple values as an array. `min` and `max` set numeric bounds for `type: "number"`.

```json
"maxResults": {
  "type": "number",
  "title": "Max results",
  "description": "Maximum items returned per query.",
  "default": 50,
  "min": 1,
  "max": 500
}
```